After a payer's claims have been mapped, loaded and checked, a consultant running the onboarding asks how the finished database gets to the part of the tool that screens providers. Step 6, "Hand off", of the LOAD-CLAIMS.md guide in the fraud-detection skill of Anthropic's anthropics/healthcare repository covers this. Claude prints the absolute path to the DuckDB file that holds the payer's claims corpus:

```
~/.claude/data/healthcare/fraud-detection/data-cache/corpus.duckdb
```

The main skill then resumes with `corpusDb=<that path>`, where the placeholder is the absolute path just printed. This is the same file that the converter targeted and that `claims-schema.sql` was applied to first. Onboarding happens once per payer, and this path is what it hands back for the sweep to read. The detectors attach the file alongside the public reference tables.